**Hosting a Claude Code plugin marketplace**

A plugin marketplace in Claude Code is described by a catalog file, `marketplace.json`, that lists the plugins it offers. Hosting the marketplace means placing that catalog where other people can reach it. Once it is there, they add it with `/plugin marketplace add`, install its plugins, and keep receiving the operator's changes after each push. Four kinds of host work: GitHub, another git host, a hosted `marketplace.json` URL, or a directory on a shared filesystem.